Before retiring an external service, an architect has to learn which Agent Skills rely on it and whom to warn. Both answers come from the internal registry that an enterprise maintains for its Skills. Required MCP servers, packages and external services appear under dependencies, and the maintaining team or person appears under owner. The remaining fields cover the supported workflow (purpose), the deployed release (version), and the most recent evaluation date with its results (evaluation status). Enterprises should also name their Skills by one consistent convention organization-wide.